**Pages my agent reads are full of boilerplate I'd rather strip. Can I edit what the browser returns before Claude gets it?**

You can, in an `execute` override on your driver. With the beta browser toolset in Anthropic's Python and TypeScript SDKs, code placed after the parent's `execute` call receives the result and may change it:

```python
class FilteredBrowser(MyBrowser):
    def execute(self, context, name, input):
        result = super().execute(context, name, input)
        return redact(result) if name == "get_page_text" else result
```

`MyBrowser` is your driver class and `redact` is a function you write. To refuse a call rather than edit its result, raise `ToolError` in Python or throw it in TypeScript. Since the override makes every member (browser action) count as implemented, disable unsupported ones through `configs`.